**Why channel sessions may not start on a self-hosted runner**

When an Owner routes Claude Tag channels to a Claude Code self-hosted environment (public beta, Team and Enterprise), the resulting sessions can't obtain server-managed settings, because Anthropic's API turns down their request. Any runner configured to require a successful fetch therefore prevents them from starting. They do continue to read `managed-settings.json` from the runner image, which makes that file the place for their rules. If your remaining sessions should be stopped on a failed fetch, give them their own environment, and set `forceRemoteSettingsRefresh` only there.